**Can Claude fold the iPhone Duo simulator itself, to an exact angle?**

*Terse version: can I tell Claude "set the hinge to 120 degrees", or must I do it with the mouse?*

You can ask Claude to do it. In the iOS Simulator pane of Claude Code Desktop (public beta, macOS), Claude can put an iPhone Duo simulator into any of its three poses, which are closed, half open, and open. It can also set a half-open hinge angle anywhere from 1 to 179 degrees, so 120 degrees is within range. For the fully shut or fully unfolded device, ask for the closed or open pose by name. You need Claude Desktop v4.29.0 or later and Xcode 27.1 or later with its iOS simulator runtime.